**Letting a clinic-scheduling agent share its work**

A veterinary clinic chain's scheduling tool has a hand-written loop that starts a separate session for each helper task and pastes the answers back into the main conversation. The developer wants the main agent to hand out that work on its own.

Claude Managed Agents (beta, header `managed-agents-2026-04-01`) provides this through multiagent orchestration, in which one agent coordinates others inside a single session. It is configured in the agent's definition, in a `multiagent` block that carries a `type`:

```json
{
  "multiagent": { "type": "multiagent_20261001" }
}
```

The deployment platform matters. Amazon Bedrock does not offer `multiagent_20261001`: there the block accepts only the `coordinator` type. Advisor models, which an agent consults for guidance while doing the work itself, are also unavailable on Bedrock.